Tool use is the approach to pick when a Claude support chatbot must answer questions that depend on real-time information. Account balances and policy details are typical cases. Embedding-based Retrieval Augmented Generation (RAG), which looks up information that has been converted into vector representations, is not sufficient for such queries. Giving Claude tools improves the chatbot's ability to respond accurately with current data.